**My script's request to create a Claude Tag Bundle timed out. I was about to fire it off again, but a colleague says that might leave us with a duplicate. Is she right?**

She is right. Claude Tag allows two Bundles to share the same `display_name`, so a matching name does not stop a repeat. Sending the Create Bundle request (`POST /v1/organizations/claude_tag/bundles`) again creates a second Bundle.

After a timeout or a 5xx error, Anthropic's beta organization API reference says to wait briefly and then list the Bundles before you resend:

```
GET /v1/organizations/claude_tag/bundles
```

That list is sorted newest first by `created_at`. If your Bundle shows up there, the first request succeeded and another one would duplicate it.